Tool use transforms Claude from a static knowledge base into a dynamic assistant that can work with live data and external systems. It does so by letting Claude request fresh information that the application's server then fetches. This makes it a fit for applications that need both AI reasoning and access to current information.